**I'm new to coding agents. I figured it's best to give Claude Opus 4.8 a short request and fill in details as we go, like I would with a colleague. Is that right?**

Front-loading the details works better. Put the task, your intent, and the relevant constraints in the first human turn, stated clearly and accurately. Claude Opus 4.8 is more autonomous than prior models, so a well-specified opening message helps it work with maximum autonomy and intelligence, and it minimizes the additional tokens spent after later user turns.

Vague or underspecified prompts that get clarified bit by bit over several user turns tend to lower token efficiency, and sometimes performance as well. For example, rather than opening with "fix the parser" and adding requirements later, describe the failure, the behavior you want, and which files should stay unchanged.